The claude.ai account settings include the control that users need to unlink an app they signed in to with Claude. It sits at **Settings > Account**, under **External apps you signed in to with Claude**. Unlinking there ends the sign-in connection between the app and the account in Sign in with Claude (beta). It can't be undone: linking again requires signing in and approving offline access, which makes a new connection.